Bus-timetable questions in a city transit app are answered by `claude-sonnet-5`, and the developer adds `claude-opus-5-6` to plan the complicated multi-transfer trips. Each request fails with `400 invalid_request_error`, although the two models look compatible.

The pairing is indeed valid in the Claude API advisor tool (beta), where an executor (the request's `model`) consults an advisor. `claude-mythos-5`, `claude-fable-5`, `claude-opus-5-6`, `claude-opus-5-5` and `claude-opus-5` can advise every supported executor except `claude-fable-5-1`, `claude-mythos-5-1`, `claude-fable-5-2` and `claude-mythos-5-2`.

A second condition can explain the error. Claude Opus 5.6 as advisor requires data retention, and it returns a 400 for an organization that doesn't meet that requirement. In that case `claude-opus-5-5` is the advisor to use:

```json
{
  "type": "advisor_20260301",
  "name": "advisor",
  "model": "claude-opus-5-5"
}
```